Project skill discovery in Claude Code starts at the directory where you launch it and walks upward. Claude Code reads `.claude/skills/` in the starting directory and in each parent directory until it reaches the repository root. A session started in `packages/frontend/` therefore still has the skills defined at the root. On Claude Code v2.1.246 or later, moving the session with the `/cd` command adds the project skills of the new directory.